**`slack_channel_id` on the Claude Tag channel list: is that the `id` field of the channel object?**

No. A Claude Tag channel object has two identifiers that are easy to confuse: its top-level `id`, and Slack's identifier stored at `slack.channel_id`. On `GET /v1/organizations/claude_tag/slack_channels`, the beta List Slack Channels endpoint of the Claude API, the `slack_channel_id` query parameter takes the second one, a value such as `C0456EFGH`. It identifies a channel of the workspace you name in `slack_workspace_id`. The parameter is optional. When you supply it, `data` holds only that channel, or nothing if the channel is not set up.